The "⋮" menu in Claude for Android, the app listed on Google Play as Claude by Anthropic, holds the "Rename" and "Delete" options for the conversation that is currently open. Users of consumer products such as Claude Free and Claude Pro tap "⋮" in the top right and then tap the option they want. Choosing to delete brings up a confirmation prompt, where "Delete" must be tapped again.